`GetAudioRawdataHelper()` provides the raw audio subscription in the minimal raw-recording flow of the Zoom plugin's `meeting-sdk/linux` skill, which targets the Zoom Meeting SDK for Linux. The bot calls `subscribe` on the helper and passes it an audio delegate object, named `MyAudioDelegate` in the example. This call is the last step and comes only after `StartRawRecording()` has succeeded.

```cpp
GetAudioRawdataHelper()->subscribe(new MyAudioDelegate());
```